A test suite at a parking-payments company checks outgoing requests, and one assertion expects the Admin API key to travel in an `x-api-key` header. After an SDK upgrade the assertion fails, though the calls to the Anthropic organization endpoints still succeed.

Nothing is broken. The API accepts an API key in either of two headers:

```
x-api-key: sk-ant-admin...
authorization: Bearer sk-ant-admin...
```

SDK and `ant` CLI releases that send API version `2026-10-21` put the key in `authorization: Bearer`, which explains the change that the test caught. The developer keeps the key in `ANTHROPIC_API_KEY`, where the default client reads it, and updates the assertion to look for the bearer header. The team's raw HTTP scripts that set `x-api-key` can stay as written, since that header is still accepted.